**I passed verification for the Claude Team plan for scientists and assumed the discount would just appear on our current Team subscription. Is there something I still need to click?**

Yes, there's one more action for you to take. Verification confirms that you're eligible, and you then apply the discounted pricing to your existing Claude Team plan yourself. Open **Settings > Account** and look under **Program verifications**. From there you can apply the pricing to an existing Team plan, provided it's one that you manage. Check your billing cycle beforehand: if the plan is billed annually and you apply the discount partway through the annual term, it switches to monthly billing at the discounted rate.